**`added_as_context: true` in remote session transcripts**

`added_as_context: true` appears on an empty `text` block in a remote session transcript from the Claude Compliance API. It marks withheld content: some of the notes for the assistant that Claude's apps add to a user's message without showing them to the user. Only those notes are withheld, and other added text is returned in full. A remote session is a Cowork session run in an Anthropic-managed cloud environment, and its transcript comes from:

```
GET /v1/compliance/apps/sessions/remote/{claude_remote_session_id}/messages
```